Contractors who look like employees create classification risk, one of four employment concerns Claude is told to check during deal diligence; the others are parachute cost from change-of-control severance triggers, the risk of losing key employees, and employment suits already pending. In litigation files, the targets are threatened claims, regulatory inquiries, pending matters with their reserves, and pattern litigation, with consumer class actions as an example. These sets come from the diligence-issue-extraction skill in Anthropic's corporate-legal plugin (claude-for-legal repository).